**The code-review subagent in my Claude Managed Agents session reached a conclusion I can't explain. How can I see which tools it called and why?**

Read that subagent's session thread. In a multiagent session (Managed Agents is in beta), each agent works in its own thread, and the thread's events are where you investigate its reasoning and tool calls. You can stream them while the agent works or list them afterward.

The session-level stream, called the primary thread, won't give you that detail. It's a condensed view that receives only critical events from subagents, such as the start and end of their work and blocking events like tool permission requests. In Python:

```python
for event in client.beta.sessions.threads.events.list(
    thread.id,
    session_id=session.id,
):
    print(f"[{event.type}] {event.processed_at}")
```